The head of operations at a mid-sized retailer knows Claude only as a place to chat. Her developers, designers, and finance staff keep asking what else exists for their kind of work, and she has been piecing together answers from hearsay.

The end of the Claude 101 course on Claude Academy gives her an overview. It finishes with role-based use cases, which show how to apply Claude to tasks across common roles. A tour of five products follows: Claude Code, Claude Tag, Claude Design, Claude for Microsoft 365, and Claude in Chrome. These closing parts come after the lessons on prompting, projects, artifacts, skills, Connectors, Enterprise Search, and Research. The full course has 13 lessons and takes 2.5 hours, and she and her staff can take it with a Claude account on any plan.